**Worked example: two researchers sort their Claude findings**

Priya and Tomas are independent researchers who have been testing Claude. Their notes hold three suspected problems, and they need to decide what to do with them.

The first note describes a possible jailbreak, a way of getting the model past its safety behavior. The second describes a possible prompt injection, where planted instructions redirect the model. Priya points out that Anthropic lists both as model safety issues for its Model Safety Disclosure Program on HackerOne, alongside harmful outputs.

The third note records an output that, in their judgment, could meaningfully help someone carry out a chemical threat. Tomas files it under harmful outputs. That category includes content that could meaningfully assist cyber, biological, or chemical threats, so it goes to the same HackerOne program.

Tomas asks how much the three reports might earn. The answer is nothing: Anthropic's Model Safety Disclosure Program is not a bug bounty, and it gives no monetary rewards.

Before sending anything, the pair open the program policy. They use it to check whether each finding is in scope, to learn the reporting guidelines, and to see what each report should include. Only then do they write up and submit their findings.

Priya adds that a security vulnerability would have taken a different route, through Anthropic's Responsible Disclosure Policy. Anthropic says it appreciates researchers who find and report potential vulnerabilities in good faith, and it ranks the security of its systems and user data as its top priority.